# Troubleshooting: a self-hosted Claude Managed Agents server won't start something new

Several settings of a self-hosted Claude Managed Agents server block a new session, run, subagent, or stream. Match the symptom to its setting, edit the settings file, restart the servers, and check that they started.

### Some agents can no longer start sessions
Check whether `workflows.enabled` was changed from its default of `true`. The setting governs whether agents can start dynamic workflow runs, which are runs that launch other agents. While it is `false`, agents that have workflows can't start sessions at all.

### A session is refused another workflow run
The session has as many open runs as `workflows.max_open_runs` permits. That setting accepts `1` to `10` and defaults to `10`, so raising it helps only if someone lowered it. At the default, end an open run first.

### An agent can't start a subagent although little is running
`limits.max_live_subagent_threads` (`CMA_LIMITS__MAX_LIVE_SUBAGENT_THREADS`) caps the subagent threads that one session holds at once, at `25` by default. Idle threads use up the allowance, because a thread stops counting only when it's archived or terminated. Either archive or terminate the threads that are finished, or raise the value within its range of `1` to `4000`. Agents in workflow runs aren't the cause, since they don't count toward this limit.

### Opening an event stream returns `429`
Clients already hold the number of streams that `limits.max_streams_per_session` (`CMA_LIMITS__MAX_STREAMS_PER_SESSION`) allows. The count covers one session together with its threads, and each server counts separately. The default is `64`. Close streams that clients no longer read, raise the number, or set `0` for no limit.